User identity and access controls are managed by L'Oréal's conversational analytics system as it runs natural language queries. Those queries are directed at the company's Beauty Tech Data Platform. The system doing the querying is the multi-agent setup described in the Claude Platform case study on L'Oréal, in which Claude orchestrates specialized agents to answer employees' questions about data.